**Q: I keep seeing "Claude Code" and "Claude Code on the web." Are those two names for one thing?**

They are related but not identical. Claude Code is the agentic coding tool made by Anthropic. Claude Code on the web is a way of running it: the Claude Code sessions execute on cloud infrastructure that Anthropic manages, and you reach them at claude.ai/code.

The distinction matters once you start automating. Routines, which are saved setups of a prompt, repositories and connectors that can run unattended, are stored in Claude Code on the web. The experimental HTTP endpoint that triggers a routine also requires Claude Code on the web to be enabled on your claude.ai account.